**Q: What should Claude do under the dpa-review skill when a vendor's agreement has no mechanism for moving data across borders?**

It should research the answer for that specific route. The dpa-review skill, part of the privacy-legal plugin in Anthropic's claude-for-legal repository, treats a vendor Data Processing Agreement without an international transfer mechanism as having no lawful transfer mechanism. Claude is told to find the currently operative mechanism for the corridor in question, meaning the origin and destination jurisdictions, along with the applicable regime, any adequacy decision and any supplementary measures. It must cite primary sources and verify that they are current. If an international transfer exists and the mechanism is missing, the skill rates the issue 🔴.